The thinking configuration and `output_config.effort` of a Claude cache pre-warm request (a `max_tokens: 0` Messages API call that fills the prompt cache early) should match those of the follow-up requests. Both values are rendered into the prompt, so a mismatch can write an entry that real traffic never hits. One limit applies: a `max_tokens: 0` request with extended thinking (`thinking.type: "enabled"`) is rejected with an `invalid_request_error`.